**Q: I keep tweaking a Claude plugin that my team uses. What's the way to share it so they can get my changes?**

Host it on GitHub. A plugin is a group of files that teaches Claude how to do a specific job, and when you host yours on GitHub, teammates can get your updates. That suits a plugin you're still refining, for example when you add a missing step to a skill or adjust its criteria.

Remember that sharing a plugin with teammates isn't automatic. Besides GitHub, you can pass it along as a `.plugin` file, have an admin provision it across your org, or, on Team and Enterprise plans, select Share to give it to specific people.